**Three ways to get an offer letter into DocuSign, as the job-post-builder skill ranks them**

The job-post-builder skill, one of the skills in Anthropic's Small Business plugin, weighs three routes for moving an offer letter toward a signature in DocuSign.

| Route | How the file travels | Status in the skill |
|---|---|---|
| DocuSign API | From a template already in the account, or a URL fetchable without credentials | Not used |
| Browser flow | Uploaded from the user's own logged-in session | Primary route |
| Email draft | Attached to a message, with a note to upload it to DocuSign manually | Fallback |

**The API.** According to the skill's routing reference, the DocuSign API does not accept file uploads. Satisfying it would mean placing the letter at a publicly reachable address. Since an offer letter names a person and states what they will be paid, the skill treats that as not an option.

**The browser.** Nothing is ever published on this route. Claude is told to open `https://app.docusign.com`, and to pause and ask the user to log in if a login screen shows up. It then clicks **Start** and **Send an Envelope**, an option that may read **New** or **Use a Template** depending on the interface version. Through "Upload Documents" it adds `[Role]-Offer-Letter.docx`, the file produced in Phase 5.

**The email.** This route comes into play when DocuSign is unavailable or when the browser flow fails at any step. Claude drafts the message through whichever mail connector is connected, Gmail or Microsoft 365. Approval is as strict here as in the browser flow: the skill requires that the user be shown the draft before it is sent.